**`GIT_SSL_CAINFO` and the runner's own clone and fetches**

`GIT_SSL_CAINFO` names a PEM file of certificate authorities for git to trust. When it is set on a Claude Code self-hosted runner (v2.1.283 or later) that uses Anthropic-managed git, the runner's own clone and fetches run without the variable. They check Anthropic-managed git against a per-session certificate file that the runner writes, built from the runner host's system CA bundle and the certificates in your file. Self-hosted environments are in public beta on Team and Enterprise plans.